**Can I turn something Claude built for me into a real desktop program, or is "Add to Dock" in my browser the same thing?**

They are different. Claude Desktop has a beta feature called Install as app, which installs an artifact that Claude made for you as an app on a Mac, Windows, or Linux computer. The app gets its own window and icon, opens like any other app, and can interact with the operating system when you explicitly allow it. The feature lets people build custom apps and share them.

The browser options "Add to Dock," "Add browser shortcut," and "Add to Home Screen" only create a shortcut, without those desktop features. Installed artifact apps aren't available on web or mobile.